A graduate student closes her MacBook overnight while Claude Code waits out a claude.ai usage limit. In the morning the limit has reset, yet her task hasn't picked up again, and she doesn't notice for an hour.

This is expected behavior. When the limit resets while the computer slept for more than about 30 minutes, Claude Code waits for her to press `Enter` instead of continuing. The `Notification` hook matcher `quota_auto_resume_stale` fires in that situation, so a hook (a shell command run on an event) can remind her. After a shorter sleep, Claude Code continues and fires `quota_auto_resume_fired` instead. Both matchers require Claude Code v2.1.234 or later.

She adds the reminder to `~/.claude/settings.json`:

```json
{
  "hooks": {
    "Notification": [
      {
        "matcher": "quota_auto_resume_stale",
        "hooks": [{ "type": "command", "command": "osascript -e 'display notification \"Press Enter to continue\" with title \"Claude Code\"'" }]
      }
    ]
  }
}
```